# Credential caching in Claude Code on Amazon Bedrock

The AWS default credential provider chain is the mechanism through which Claude Code obtains AWS credentials for Amazon Bedrock. Running through it is called resolving the chain. Claude Code does this once and keeps the resulting credentials in memory.

**Lifetime.** How long cached credentials are reused depends on whether they expire. Those with an expiration are reused until five minutes before it. Those without one are reused for an hour. A profile backed by AWS SSO therefore asks IAM Identity Center for credentials about once per credential lifetime.

**Invalidation.** The cache can also end early. If the API answers with a credential error, Claude Code clears the cache, and the retry resolves fresh credentials from the chain.

**Coverage.** Four methods are cached: profiles saved by `aws configure`, access key environment variables, SSO profiles, and AWS Management Console credentials obtained with `aws login`. An Amazon Bedrock API key falls outside the cache, since that bearer token does not use the provider chain.

**Time limit.** The resolve that fills the cache is allowed 60 seconds. A stalled step makes the request fail with `AWS default-chain credential resolve timed out`. One example is a `credential_process` helper waiting for input it cannot receive.

**Turning the cache off.** This setting makes Claude Code resolve the chain for every API request:

```bash
export CLAUDE_CODE_SKIP_AWS_CRED_CACHE=1
```

It has a second effect: those per-request resolves run without the 60-second limit.